A maintenance planner's exported files cover one month. He suggests fetching a full year from the live systems, reasoning that more history cannot hurt.

The data-consolidate skill in Anthropic's Claude for Manufacturing plugin says that it can. In Step 3, Pull connector data, Claude pulls the ERP (the enterprise resource planning system, either NetSuite or Infor M3) and any live CMMS connector (the maintenance system holding assets and maintenance work orders). Both pulls are scoped to the same date window as the file exports.

The reason lies in how the skill treats failed matches. It classifies every key that fails to match into one of eight mismatch classes, and pulling a wider window than the files cover "creates Class 7 mismatches out of nothing." For the planner, the connector pull therefore covers the same month as his files.